Consider a streamed Claude API request with a JSON output format: some text has reached the client, then a refusal arrives, and no other model takes over. A streamed strict tool call that a refusal interrupts ends the same way. Both outcomes belong to streaming alone, and they occur when a model later than Claude 5.5 is the requested model or one of the fallback models. They are the stream-only schema cases of server-side fallback, a beta feature.